**Q: Checking my reading of the Anthropic PHP SDK's naming convention: a new public name should be `UserID` with both letters capitalized, and a brand like `GitLab` keeps its capital L. Correct?**

Yes. REVIEW.md in anthropics/anthropic-sdk-php covers new hand-written public names, parameters and options in PascalCase and camelCase. An initialism such as API or ID must be in capitals, as in `APIKey` and `UserID`, unless it starts a camelCase name. A product name that isn't an initialism must keep its capitals, as in `GitLab`. A word in the wrong case is reported as Important.

The rule has exceptions. It does not apply to a name, parameter or option that overrides or implements an existing one, or that is the same option on another client.